**Tokens and bytes: three thresholds that a growing session can reach**

As a conversation on a self-hosted Claude Managed Agents server grows, three settings decide what happens to it. One is measured in tokens and shrinks the history. The other two are measured in bytes and can end the session permanently.

*Compaction trigger.* `compaction.triggers` maps a model ID to the context size, in tokens, at which a turn on that model compacts its history. Without an entry, the trigger sits at about 90% of the model's context window. Values start at `50000`, every listed model has to support compaction, and the setting exists only in the settings file.

*Model request size.* `limits.max_model_request_bytes` (`CMA_LIMITS__MAX_MODEL_REQUEST_BYTES`) bounds the bytes of messages in a single model call, at `67108864` (64 MiB) by default. Oversized messages get two remedies in order: images and PDFs are dropped, and then the messages are summarized. The session ends if they still don't fit. The only reason to increase this value is a model gateway that accepts larger calls.

*Event read size.* `limits.max_event_read_bytes` (`CMA_LIMITS__MAX_EVENT_READ_BYTES`) bounds the bytes of one thread's events that the server reads into memory. A turn that reads a bigger thread ends the session. The default, `0`, ties the value to the container's memory limit, and the startup log prints the effective value on its `event read limit` line.

Any non-default value for either byte limit should be 1 MiB or more.

```yaml
compaction:
  triggers:
    acme-sonnet: 80000   # tokens; acme-sonnet must support compaction
limits:
  max_event_read_bytes: 0            # derived from memory
  max_model_request_bytes: 67108864  # 64 MiB
```